Marta writes long prompts in the Claude Code CLI by speaking them, and she switches between holding a key to talk and tapping once to start and again to send. She wants a different key for both styles and assumes she has two shortcuts to find and change.

There is only one. Voice dictation in the Claude Code CLI, which transcribes speech into the prompt input, is triggered by the keybinding action `voice:pushToTalk`. That action lives in the `Chat` context, and its default key is `Space`. Hold mode (`/voice hold`) and tap mode (`/voice tap`) share the binding, so whatever key Marta assigns applies to both. To change it, she edits `~/.claude/keybindings.json` and assigns her preferred key to `voice:pushToTalk` in the `Chat` context.